**Avoiding a duplicate action after a dropped MCP connection in Claude Code**

A tool meant to create an issue or record may have finished its work even though no answer reached Claude Code. Before anything is retried, open the service the tool acts on and look for that issue or record, since a repeated call could create it twice. This uncertainty arises when the connection to an HTTP MCP server or claude.ai connector drops mid-call, and Claude Code reports it as `MCP server "<name>" connection closed before the tool call was answered`.